A support team lead suspects that one busy Slack channel accounts for most of Claude's cost there, and she has been counting messages by hand. The legacy Claude Enterprise cost report, `GET /v1/organizations/analytics/cost_report`, breaks cost out by originating channel:

```bash
curl -G https://api.anthropic.com/v1/organizations/analytics/cost_report \
    -H "Authorization: Bearer $ANTHROPIC_API_KEY" \
    -d 'starting_at=2026-09-01T00:00:00Z' \
    -d 'group_by[]=slack_channel_id'
```

The `slack_channel_id` field is populated only with that grouping. It is null for usage outside Slack, for some Claude Tag (Claude in Slack) usage that has no channel recorded, and for usage recorded before channel attribution was enabled. A null value therefore does not prove that the cost came from outside Slack. The request needs a Claude Enterprise plan and an API key with the `read:analytics` scope, and new integrations should use `GET /v1/organizations/analytics/cost`.